Two engineers at a moving company disagree about which feature their estimator needs on Claude Opus 5.5, a model that returns a 400 error when a tool call is forced. One cares that the arguments sent to the truck-booking function are well formed. The other cares that the final quote parses into the same JSON fields each time.

They are describing two separate features of the Claude Messages API. Strict tool use addresses the first concern: adding `strict: true` to a tool definition makes the tool's inputs match its schema. Structured outputs address the second: they put Claude's response itself in a fixed JSON shape.

The test is what must conform, the inputs to a tool or the reply. With either alternative, `tool_choice` (the parameter controlling whether Claude calls a tool) stays at `auto`, which works on every model and leaves the decision to call with Claude.